**Q: I've always understood that an automated control can be tested once for the period. Does the audit-support skill in Anthropic's finance plugin agree?**

Yes, with conditions. For automated controls, which IT systems enforce without human intervention, the skill says one test of operating effectiveness is typically sufficient for the period if the system configuration has not changed. That single test is supplemented by testing of change management IT general controls (ITGCs), and those ITGCs must be verified as effective. If the system changed, the control is re-tested. Design is tested too: the tester confirms that the system configuration enforces the control as intended.